**Triage log: three internal tickets about BAAs and Enterprise Frontier Safeguards**

These tickets come from teams at companies that want to offer Enterprise Frontier Safeguards (EFS) to their Claude customers. EFS keeps an eligible customer's safety data in a bucket that the company or the customer holds, and offering it is in beta. A BAA is a Business Associate Agreement with Anthropic, and PHI is protected health information.

**Ticket 1: "Our organization processes PHI, but we have a BAA. Can we accept the terms on Claude Platform and get EFS?"**
Resolution: no. On Claude Platform, accepting the terms opens EFS only to organizations that don't process PHI. Holding a BAA leaves that rule as it is.

**Ticket 2: "We have a BAA. Can we run EFS through a cloud provider instead?"**
Resolution: two platforms are closed to this company for now. With a BAA in place, EFS is not currently available on Amazon Bedrock or on Claude Models on Google Cloud (Google managed). The restriction on these two platforms is tied to having the BAA.

**Ticket 3: "We have a BAA and Legacy Zero Data Retention (ZDR). Should we confirm that our existing organization is free of PHI so that we can continue?"**
Resolution: don't make that confirmation. The warning covers both routes, the Verification Portal and the Anthropic account team. A company with a BAA and Legacy ZDR together uses EFS in a new organization and not in its current one.

**Questions to ask when a similar ticket arrives**
1. Does the organization process PHI?
2. Does the company have a BAA, and which platform does it plan to use?
3. If there is a BAA, does the company also have Legacy ZDR?